To return from the detail view in Claude Code's earlier diff viewer, press Escape, which handles going back by way of `diff:dismiss`. This viewer is what `/diff` shows outside fullscreen rendering after `cc-plugin-diff` is disabled in `/plugin`. Left served as the default back key in the detail view until v2.1.203 removed that binding. The dedicated action it triggered still exists in the `DiffDialog` context with no default key, under the name `diff:back`.